Handing off a coding task and walking away is possible with Claude Code. Two inputs get the work moving: a selected GitHub repository and a description of the desired result. Nobody has to watch the task or stay on the page, because Claude continues once it has begun. This unsupervised delegation is provided by cloud sessions, the Claude Code sessions that run remotely rather than on the user's computer.